**Q: Our app's users give feedback midway through a task and have different preferences. We've been using a fixed pipeline with the Claude API. Would an agent cope with that better?**

This is where agents are strong. An agent, in which Claude receives a goal and a set of tools and decides how to combine them, can adapt its approach based on user feedback and preferences. That is difficult to achieve with a rigid workflow, where the sequence is defined in advance.

A social media video agent, for example, might generate a sample image, get the user's approval, and then create the video. This flexibility makes agents powerful for dynamic, user-responsive applications. It comes with trade-offs in reliability and cost, and workflows remain the right fit when you know the exact steps.